A managing director once opened a finished deck and found a bright note still reading like a reminder to the author. She wants to know how helper notes are kept out of what clients see.

The Content Mapping Reference in the pitch-deck skill of Anthropic's Pitch Agent plugin (anthropics/financial-services) says templates often carry three kinds of guidance. Instruction boxes are colored boxes holding guidance text, often with a yellow background and white text. Placeholder text sits in [brackets] and marks what to replace. Example content is sample material that shows the expected format. The reference draws a key distinction: instruction boxes tell the author what to do and should be reformatted or removed in the final output, whereas output areas are where the content goes. A leftover colored note like hers should have been reformatted or removed.